**A user sent a looping GIF of a UI bug to our Claude-powered support bot, and the reply only covered the opening screen. Did we set the media type wrong?**

The media type isn't the cause. GIF is a supported format under `image/gif`, but animations are unsupported, and only the first frame gets used. To show a sequence, extract the frames that matter and send them as separate labeled images in one request.

Claude's vision feature accepts four formats, each with its own `media_type` value for base64 sources:

- JPEG: `image/jpeg`
- PNG: `image/png`
- GIF: `image/gif`
- WebP: `image/webp`